The address `mcp.cypress.io` is where Claude's connection goes when it uses the connector bundled with the Cypress plugin from the claude.com marketplace. That plugin promises a link to Cypress Cloud for seeing test results, and alongside its skills it ships one connector pointed at this host. On the marketplace listing, the connector is labeled Cypress Cloud.